Which value did an attestation have when it ended automatically? The Security posture event in the Activity Feed of Anthropic's Compliance API answers this twice, with equal `status` and `previous_status` values drawn from `completed`, `accepted_risk`, and `control_failed`. The event may trail its cause, it never occurs for attestations of manual controls, and not every change that could end an attestation triggers it. Its `action` value is `lapsed`.